A logistics-training company keeps two Java codebases. The quiz engine builds with Gradle, the certificate service builds with Maven, and both are about to start calling Claude.

Both projects depend on the same artifact, the Anthropic Java SDK, and only the notation differs. The quiz engine needs one Gradle line:

```kotlin
implementation("com.anthropic:anthropic-java:3.27.0")
```

The certificate service spells out the same coordinates in a Maven dependency:

```xml
<dependency>
    <groupId>com.anthropic</groupId>
    <artifactId>anthropic-java</artifactId>
    <version>3.27.0</version>
</dependency>
```

The group is `com.anthropic`, the artifact is `anthropic-java`, and the version is `3.27.0`. This artifact provides `AnthropicOkHttpClient`, the class used to create a client for the Claude API, and it requires Java 8 or later. Cloud platform integrations and the client-side MCP helpers are not part of it. They ship as separate add-on artifacts that are declared next to it.